Miriam has just been made head of sales at a logistics software firm. Her chief executive wants a plan by next quarter for putting an AI assistant in the hands of all her account executives, and she has never run a rollout like this before.

Anthropic published material for this job on September 15, 2026. "Building an AI-native revenue organization" is a guide for revenue leaders on rolling out Claude across a sales organization, and it is listed under the product Claude Cowork. Anthropic says it put the guide together to help revenue teams get the most out of AI. It covers three things Miriam's plan needs: the setup decisions to make first, a three-phase rollout plan, and a framework for measuring ROI (return on investment). She can build her proposal around those three parts.